`disabled_reason` is the machine-readable explanation attached to a Claude Managed Agents (beta) webhook endpoint that was disabled automatically. The value `auto-disabled: endpoint URL resolved to an invalid address` means the URL resolved to a non-public IP address when Anthropic connected, which disables the endpoint immediately. The value `auto-disabled after sustained delivery failures` means deliveries failed continuously for a sustained period. That second trigger measures how long failure lasted without interruption, not how many deliveries failed. Any single `2xx` resets the window, so an intermittently failing event can't disable the endpoint alone.